Draup for Sales is a plugin listed in the Claude marketplace at claude.com/marketplace/plugins/draup-for-sales. It supplies account intelligence for business-to-business (B2B) sellers, meaning information about the companies they sell to. Its listing names six subjects that it covers for any company: priorities, buyers, signals, tech stack, deals and hiring. The information comes from Draup's proprietary data.